Two objections came up when a wine importer's team considered the Claude API SDK tool runner (beta) for their inventory assistant. One developer didn't want to adopt Zod or Pydantic just to describe tools. Another feared it would be hard to tell which message was Claude's actual answer about stock levels.

Neither is a reason to write a manual loop. The runner doesn't require Zod or Pydantic: TypeScript's `betaTool()` and Python's `@beta_tool` accept raw JSON Schema, and other SDKs use plain structs, maps or classes. Detecting the final turn is easier with the runner, not harder. Iteration ends when Claude stops calling tools, and the last message yielded is the final response, so the app keeps that message and shows it. Most SDKs also offer a one-shot variant, named `runner.until_done()`, `runner.runUntilDone()` or `RunToCompletion()`.